**Using `failed` when a tool breaks or can't start**

`failed` marks a `tool_result` that tells Claude a call has ended, in async tools on the Claude Messages API. Use it in two error cases: a quick tool fails, or a slow tool can't start. Answer the call with the `failed` result, and don't let the error end the loop. The sample Python loop handles errors this way. The programs in the docs tutorial "Build an async tool loop" leave the step to you for your own tools, whichever SDK language you pick.